A mobile MCP client prefers to wake up rarely, while a client on an unreliable network prefers to detect a disconnect quickly. The server wants to cap its effort on idle streams, and either party may sit behind an intermediary that drops idle connections. No single heartbeat interval serves all of these. The solution gives each side one knob: the client proposes an interval, and the server grants the value that counts. This suggest-and-grant pattern, also used for webhook TTLs, sets the heartbeat in the Model Context Protocol Events extension (SEP-3415, created 2026-10-05).